An engineer building a warehouse scheduling agent plans to attach his own encryption key to a test workspace as a quick trial, expecting to roll everything back afterward.

One side effect won't roll back. Access Transparency, which records Anthropic personnel access to the data it covers, can't be turned off once it's on. It turns on for one workspace at a time, and the triggers depend on the platform:

- **Claude Platform or Claude Models on Google Cloud (Anthropic managed):** turning on Enterprise Frontier Safeguards (EFS, in beta), attaching a customer-managed key, or turning off Anthropic Human Review for the workspace.
- **Claude Platform on AWS:** turning on EFS for the workspace or attaching a customer-managed key to it.

His trial would trigger it on any of these platforms. His Anthropic account team can say which organizations and workspaces already have Access Transparency.